**Was this your retry, or a colleague's credential?**

Ask that question before touching a Bundle credential that matches your hosts and path prefixes. A resent add request usually runs into the credential that its own first attempt stored, and you can stop there. Without a resend, the match might hold another person's secret, which can't be restored, so read it first using the ID in `error.details.credential_id`. The Claude Tag API, in beta and available only to Claude Enterprise organizations, reports the match as `credential_already_exists` with status `409`.